To keep histories tidy, a food bank's volunteer-coordination bot repeats "Saturday pickups are suspended" as an operator note on every turn and deletes the previous copy. Long conversations now fail.

The note is a mid-conversation `role: "system"` message, which works on models that accept system messages. On Claude models with preserved thinking, deleting or rewording one makes the thinking after it invalid, and the request then fails the Claude API's prefix check and can get a 400 error.

The bot should send a system message only when something has changed, then leave it in place for the rest of the conversation. When pickups resume, it appends a new message after the newest user message:

```json
{
  "role": "system",
  "content": "Saturday pickups have resumed. You can schedule volunteers for them."
}
```

A reminder meant for just one turn has a separate mechanism: a system message that clears itself.